The connected status of a connector in claude.ai is the success signal for OAuth sign-in through a Claude Enterprise MCP tunnel. A connector is the entry through which Claude reaches an MCP server at its tunnel hostname. After you connect it from your own connector settings, sign in and approve access, the connector shows as connected if sign-in is working. Checking the server's tools takes a further test, made with a tool call.